A long OpenTelemetry span for a Claude request may include more than one attempt. The `anthropic` SDK emits a single span for the entire API call, and any retries it performs fall inside that span's duration. Counting SDK spans therefore counts calls, not attempts. To tell whether the SDK resent a request, look on the span for the attribute that shows up only after a retry in this beta tracing feature: `http.request.resend_count`.